**What should I watch for when testing Claude Fable 5.2 on a long agentic run, like a multi-file migration?**

Check how turns end and how much the user gets told. On long, multistep tasks, Claude Fable 5.2 sometimes closes a turn with work unfinished. It takes three forms: a list of what's left, an offer to continue, or a stop at an ordinary obstacle. Expect it more often at the `low` and `medium` effort levels. Separately, Claude Fable 5.2 can go through a long series of tool calls while writing little text for the user, and it might make its very first tool call without announcing what it's about to do. Both behaviors can appear with no code change on your side.